Assistant messages containing `mcp_tool_listing` blocks carry an MCP server's tool list forward through a conversation. The API puts one such block at the start of a response for each server whose list it fetched, under the `mcp-client-2026-09-15` beta (Claude API and Claude Models on Google Cloud (Anthropic managed)). Return the message exactly as received, listing blocks included, and subsequent requests work from that list without querying the server again. The condition is that `mcp-client-2026-09-15` stays on each request that includes one of these blocks.